Someone who wants to check a link, an email, a phone number or a domain against threat intelligence without leaving Claude can do so with a plugin from the Claude marketplace. The threat data behind those checks comes from Malwarebytes, and the plugin carries that company's name. Its marketplace entry, titled Malwarebytes, sums up the purpose in one line: "Check links, phones, and emails for scams."